**Abandoning a tool loop partway through**

Wen's research assistant lets analysts cancel a long question midway. When that happens, her Python job simply drops the object that was driving the back-and-forth between Claude and her search functions, and she wants the cancelled question's timing record to finish properly.

That object is the Claude Python SDK's tool runner, created by `client.beta.messages.tool_runner()`. With OpenTelemetry tracing on, the whole loop is covered by one span (a timed step in a trace) named `anthropic.messages.tool_runner`. For a runner that has been stopped and won't be resumed, the right step is to close it:

```python
runner.close()
```

Besides closing the runner, this call ends the `anthropic.messages.tool_runner` span. Wen adds it to her cancel handler, for runners that she has no plan to continue. SDK tracing is in beta, so span names and attributes can change between versions.